Chen is porting a credential-refresh script for agent sessions to Google Cloud (Anthropic managed). He can't see where the project and workspace should go, or what replaces the API key.

For the beta Managed Agents endpoint Update Session Resource, the Google Cloud form puts the project and workspace ID in the URL path and authenticates with an access token printed by `gcloud`:

```bash
curl https://claude.googleapis.com/v1/projects/$ANTHROPIC_GOOGLE_CLOUD_PROJECT/locations/global/workspaces/$ANTHROPIC_GOOGLE_CLOUD_WORKSPACE_ID/invoke/v1/sessions/$SESSION_ID/resources/$RESOURCE_ID \
    -H 'Content-Type: application/json' \
    -H 'anthropic-version: 2026-10-21' \
    -H 'anthropic-beta: managed-agents-2026-04-01' \
    -H "Authorization: Bearer $(gcloud auth application-default print-access-token)" \
    -d '{
          "authorization_token": "ghp_exampletoken"
        }'
```

The location segment is `global`, and the usual `/v1/sessions/...` route follows `/invoke`. The version and beta headers match those sent to the Claude API directly. Chen should keep two tokens apart: the bearer token authenticates his call, while `authorization_token` is the repository's new credential. Currently only `github_repository` resources support rotation.